Priya builds a mobile app for a bakery chain and works with Claude Code most evenings. Each new session, she finds herself explaining the same project background again, and she wants something that carries what was learned from one session into the next.

Cognee Memory, a plugin listed in the Claude marketplace, is made for this. It gives Claude Code a Cognee knowledge graph memory, and its listing names three capabilities: session-aware storage, auto-routing recall, and persistent learning across sessions. The third one matches Priya's complaint, since learning that persists across sessions is what she is missing.

The plugin supports two ways of running: local mode and Cognee Cloud. Priya can find the listing at claude.com/marketplace/plugins/cognee-memory, where an "Add to Claude" link is provided.